Ahead of a street food festival, the developer of a food truck directory needs a short pitch for every vendor. The first draft is a PHP loop that makes a separate call to Claude per truck, and the developer would rather hand over the whole list at once.

The Message Batches API is made for that: one call in the Claude PHP SDK submits several message requests together. The named argument `requests:` takes an array in which each element has an ID and its own parameters:

```php
$batch = $client->messages->batches->create(requests: [
    ['customID' => 'req-1', 'params' => [...]],
    ['customID' => 'req-2', 'params' => [...]],
]);
```

The returned `$batch` has an `id`. The script polls `$client->messages->batches->retrieve($batch->id)` until `processingStatus === 'ended'`, then reads the pitches with `resultsStream($batch->id)`. Since results arrive in any order, each one is matched to its truck by `$entry->customID`.